`new ToolUnion(new WebSearchTool20260318())` declares the web search variant with dynamic filtering in the Claude API C# SDK. It is sent on the non-beta `client.Messages.*` endpoint and applies to Claude 4.6 and later models, with Fable and Mythos included. There are three cases where `WebSearchTool20250305()` is used in its place: older models, Vertex, and Foundry deployments hosted on Azure.

```csharp
Tools = [new ToolUnion(new WebSearchTool20260318())]
```